**When are applications reviewed, and what if I can't wait?**

*Submitted to Anthropic's External Researcher Access Program today. Paper deadline is close. When do they look at it?*

Submissions are evaluated on the first Monday of each month. Anthropic uses that schedule to run the program sustainably and to give all applicants fair consideration, so an application sent just after a first Monday waits for the following month's round. If that timing is a significant obstacle for your research, you're welcome to purchase API credits in the interim and begin working immediately. Having an application pending for the program's free credits does not block you from buying credits.